**A one-entry body leaves a one-entry list**

Take a Claude Tag Bundle with write access to `acme/api` and to `acme/web`, the latter added in claude.ai. Someone sends:

```json
{"repositories": ["acme/mobile"]}
```

If the request succeeds, `acme/api` and `acme/web` are both dropped from the write access list, while the omitted read-only list is untouched. Reading the current list first and merging in what should stay avoids the loss. Order, letter case, and duplicates make no difference. This replacement behavior is how Update Bundle Repositories works in the beta Claude Tag API (Claude Enterprise organizations only).